**Zencoder's Path with the Claude Code SDK, Stage by Stage**

This sequence follows Anthropic's customer case study on Zencoder.

**Starting point.** Founder Andrew Filev and a global team of 60+ engineers were building a platform of enterprise-grade AI coding agents that plug directly into developer workflows. Zencoder's customers, professional developers at small startups and at Fortune 500 enterprises alike, needed AI assistance to deliver production-quality code rapidly.

**Defining the requirements.** For its enterprise platform, Zencoder needed multi-repository indexing that was both fast and deep, enough for million-line codebases and complex microservices architectures. It also needed cost-efficient access to elite LLMs, because simpler models couldn't handle sophisticated enterprise code.

**Integration.** Zencoder had already adopted MCP, and the Claude Code SDK's support for it, among other industry-standard patterns, made the work natural and straightforward. The case study credits "clean, well-documented APIs" with letting the team bypass integration challenges and begin building features.

**Rollout across the suite.** The SDK ultimately reached every part of Zencoder's agent lineup. That covered the agents for coding and unit testing, the specialized agents that handle jobs like migrations, documentation and team-specific workflows, and Zentester, the end-to-end testing agent that uses UI test automation to check entire user flows.

**Plans at the time of the case study.** The roadmap centered on more autonomous capabilities and more enterprise features. Zencoder was working on enhanced CI/CD integration for 24/7 autonomous development, remote agents with security-first deployment, and multi-agent pipelines for complex workflows. The team also planned to keep building on its testing strengths to push quality assurance further.